# Field reference: what the Claude API returns when code pauses on a tool

In programmatic tool calling, a supported model such as `claude-opus-5-6` writes Python that calls your tools inside a code execution container (tool version `code_execution_20260120` or later). When that code reaches one of your tools, the API pauses it and responds with `stop_reason: "tool_use"`.

| Part of the response | Meaning |
|---|---|
| `server_tool_use` block with `name` `code_execution` | The code run. Its `input.code` holds the Python source. |
| `tool_use` block | The call that you must answer, with `id`, `name` and `input`. |
| `caller` | How the tool was called. Every `tool_use` block has it. |
| `caller.tool_id` | For programmatic calls, the `id` of the `server_tool_use` block that made the call. |
| `container.id` | The container holding the paused code. |
| `container.expires_at` | A timestamp returned alongside the container ID. It is not the deadline for your result. |

The `caller` object takes one of two shapes. A traditional call made by the model itself looks like this:

```json
{ "type": "direct" }
```

A call made from running code adds a pointer to its origin:

```json
{
  "type": "code_execution_20260120",
  "tool_id": "srvtoolu_abc123"
}
```

The IDs are easy to confuse. In a response where the `tool_use` block has the `id` `toolu_def456` and the `caller.tool_id` `srvtoolu_abc123`, the first names the individual tool call and the second names the code execution run that produced it. Comparing `caller.tool_id` with `server_tool_use` IDs matches each call to its run.

The container is the same kind that ordinary code execution uses. Each request gets a new one unless you reuse an existing container.